Running on AWS does not by itself decide which string names Claude Sonnet 5, because three AWS offerings use three different IDs. Amazon Bedrock expects `anthropic.claude-sonnet-5`, and Amazon Bedrock (bedrock-runtime) expects `global.anthropic.claude-sonnet-5`. Claude Platform on AWS takes no prefix at all. It shares its ID with the Claude API, Microsoft Foundry and both versions of Claude Models on Google Cloud, the Google managed one and the Anthropic managed one:

```text
claude-sonnet-5
```